**Recovering a lost artifact link**

An artifact's URL, printed when Claude Code first published that interactive page to claude.ai, can disappear from the terminal after you run `/clear` or start a new session. The link is still recoverable, since Claude Code looks up artifacts in your claude.ai account. Inside Claude Code, run `/artifacts`. If you'd rather look in a browser, the pages you've created are in your gallery at claude.ai/code/artifacts.